**Q: For a dashboard, can I treat the length of `plugin_ids` as the number of plugins active in a Claude Tag Bundle?**

That count can be too high. When you read a Bundle's plugins through the Claude Tag API, `plugin_ids` can hold entries that don't load into Claude's Slack sessions, and a deleted plugin is one example. An ID in the list shows that the Bundle holds the entry, and it doesn't prove the plugin loads.

These entries don't need cleaning out before you change the list. An update sends the Bundle's full list, and you can send back the entries that don't load along with the rest. The Claude Tag API is in beta and available only to Claude Enterprise organizations.